For two days, a developer at a pet-sitting marketplace has been looking for an "international edition" of Claude to rewrite sitter profiles in French, German and Indonesian. No special edition is needed: multilingual support is available on every Claude model. The developer can choose `claude-opus-5-6`, `claude-sonnet-5-6`, `claude-haiku-5-5` or an earlier model such as `claude-opus-4-8`, and all of them include it.

Being available everywhere does not make results identical in every language. Performance varies by language and is particularly strong in widely spoken ones, so the marketplace should test its own three languages on real profiles. In production, the target language should be stated explicitly. The system prompt is the most reliable place for it, because the instruction then stays stable across every turn of a conversation.